**My Managed Agents environment has `allow_package_managers` and `allow_mcp_servers` turned on, but web search comes back with nothing. Why?**

Neither flag opens any hosts for the web tools. In a Claude Managed Agents (beta) cloud environment with `limited` networking, `allow_package_managers` and `allow_mcp_servers` widen what the sandbox can reach, while `web_search` and `web_fetch` gain nothing from them. Those tools are matched against `allowed_hosts`. If that list has no hosts in it, no `web_search` call produces a result and no `web_fetch` call produces a page. Add the hosts you want searched or fetched to `allowed_hosts`, keeping in mind that the sandbox can then reach them too.